# Score averaging inside run_test_case

`run_test_case` is the Python function where an evaluation of code generated through the Claude API can merge its two scores. It calls `grade_by_model(test_case, output)`, the model grader, and reads the `"score"` key of the result. It also calls `grade_syntax(output, test_case)`, the code grader's syntax check. A simple approach then takes the average of the two numbers:

```python
model_grade = grade_by_model(test_case, output)
model_score = model_grade["score"]
syntax_score = grade_syntax(output, test_case)

score = (model_score + syntax_score) / 2
```